The Console is the place to investigate a 403 Forbidden (`permission_error`) from the Claude API. Two things should be reviewed there: the access that the organization has, and the workspace settings. They matter because one cause of a 403 is that the credential's organization or workspace isn't allowed to perform the requested operation. Since a 403 is not retryable, repeating the call is no substitute for this check.